**Running a skill that came from a plugin**

You installed the Claude Code plugin `my-first-plugin`, its `hello` skill greets the user, and you want to try it. In a session, type a slash, the plugin's name, a colon, and then the skill's name:

```
/my-first-plugin:hello
```

The part before the colon is there because Claude Code prefixes the name of every plugin skill with the name of the plugin that provides it. Skills from your own plugins follow the same naming rule.